**What happens after a version tag is pushed (MCP Registry, DNS login)**

Pushing a tag such as `v1.0.0` can release both an npm package and its MCP Registry entry. The npm package goes out first. Next the job installs cosign and verifies the `mcp-publisher` archive, pinned at `v1.8.1` through `MCP_PUBLISHER_VERSION`, before unpacking anything; DNS login and publishing follow. This sequence is the DNS example of `.github/workflows/publish-mcp.yml`, which matches tags `v*` and needs no permission beyond `contents: read`. The registry is still in preview.

```bash
cosign verify-blob \
  --bundle "$archive.sigstore.json" \
  --certificate-identity "https://github.com/modelcontextprotocol/registry/.github/workflows/release.yml@refs/tags/${MCP_PUBLISHER_VERSION}" \
  --certificate-oidc-issuer "https://token.actions.githubusercontent.com" \
  "$archive"
tar xzf "$archive" mcp-publisher
```